Claude Duet takes its model and effort level from a choice that the user makes in Settings. Anthropic's Claude changelog of December 21, 2026 states that this choice applies in two places: chat, and tasks that the user starts. The option is offered on Pro, Max, and Ultra plans, and on Team plans when the organization's settings allow it.